Every Thursday night, a sales manager at a logistics firm stitches together the next day's forecast, while his reps build pitch slides and account summaries by hand. He would hand some of this to an AI assistant, but only if he can check where each claim came from.

Anthropic's Claude for sales page addresses this under the heading "Polished content, ready for review." According to Anthropic, Claude returns three kinds of deliverable: account briefs, proposal decks in the team's own template, and Friday forecasts. Each arrives ready for review, with citations linked to sources. The linked citations are what meet the manager's condition, because he can follow a statement back to its origin when he reviews the draft.